# Troubleshooting: the agent keeps working after Google Cloud access was revoked

**Applies to:** Claude Managed Agents (beta) on Claude Models on Google Cloud (Anthropic managed).

**Symptom:** You revoked Google Cloud access to shut an agent down. The session is still running, or a scheduled deployment (one that starts sessions on a schedule) is still active.

**Cause:** This is expected. Revocation stops neither a running session nor a scheduled deployment. Each has to be stopped with the Managed Agents controls.

**Fix:** Work through these steps in order.

1. Send the session a `user.interrupt` event with nothing else alongside it. The model response stops immediately, although a tool call in progress can finish first.
2. When the agent runs on a schedule, pause its deployment so that no further scheduled run begins. Archive the deployment if the schedule should never run again.
3. If a key may have leaked, go to the service that issued it and rotate it there.
4. Check for open workflow runs. An interrupt ends none of them, so send a `user.message` asking the agent to stop them.
5. Wait until the session is `idle`. Archiving and deleting are both unavailable while it runs.
6. Archive the session if you want its history, or delete it once the history is no longer needed. Deletion is permanent and removes the record, events, and sandbox.

**Related surprises:** A paused deployment still accepts manual runs, and neither pausing nor archiving it ends sessions that have already started. Whatever the agent did or sent before the interrupt is not undone.